**Google KMS keys for MCP Registry DNS authentication**

A Google KMS key can serve as the signing key for DNS authentication to the official Model Context Protocol (MCP) Registry, currently in preview. Setup logs in with the gcloud CLI, sets the project, creates a global keyring and an Ed25519 signing key, and enables Application Default Credentials so the `mcp-publisher` tool can sign:

```bash
gcloud auth login
gcloud config set project "${MY_PROJECT}"
gcloud kms keyrings create "${MY_KEYRING}" --location global
gcloud kms keys create "${MY_KEY_NAME}" --default-algorithm=ec-sign-ed25519 --purpose=asymmetric-signing --keyring="${MY_KEYRING}" --location=global
gcloud auth application-default login
```